Routine backups can hold copies of Claude Tag data for a limited time after it has been deleted, until those copies age out. When an action in Slack or Claude admin settings triggers the deletion, the process begins immediately but finishes in the background. The lingering backup copies are possible in that case and also when the deletion came from the Enterprise plan setting **Retention period for Claude Tag sessions**.